When your computer will be shut down before Claude Code finishes, Remote Control is ruled out, since it keeps the session on that machine and needs it on. The option that carries on after the laptop closes is a cloud session. Wanting several tasks going at once points the same way, as does a repository that isn't cloned locally or a wish to skip local setup altogether. Check first that what the task needs has been pushed to the repo.